**Q: A Claude Code mod draws a pane next to my conversation and it's too narrow. I pressed Ctrl+X Up expecting it to get taller, but it got wider instead. Is that a bug?**

That's the intended behavior. Ctrl+X Up and Ctrl+X Left both run one action, `pane:grow`, which gives the pane more room. Its counterpart, `pane:shrink`, is bound to both Ctrl+X Right and Ctrl+X Down and gives the pane less room.

The pane's position decides which dimension changes, not the arrow you press. When the pane sits beside the transcript, the two actions change its width. When it sits above the prompt, they change its height. Both actions belong to Claude Code's `Pane` keybinding context, which applies while a mod's pane has keyboard focus.